Creating, updating, upserting and deleting are the four ways to change Zoho CRM records from Claude, and six tools cover them. Creation uses Create_Records, updates use Update_Record or Update_Records, upserts use Upsert_Records, and deletion uses Delete_Record or Delete_Records. The Claude marketplace listing that provides these tools is the Zoho CRM MCP server.